"Records available since" is a field on the internal dashboard of a home-renovation estimator that runs on the Claude API. The developer filled it with the product's launch date, although logging of Anthropic staff views was switched on for the workspace only this morning.

The launch date overstates it. Access Transparency, which writes `anthropic_access` events to the Compliance API Activity Feed, applies from the time it is enabled for an organization or workspace. Content that was already in the retention window at enablement might also generate events when accessed, but Anthropic does not guarantee coverage for content written before enablement. The enablement date is the start of reliable coverage, so it belongs in the field. The developer also adds a footnote for the first hours, since there might be a delay of up to 2 hours between enabling Access Transparency and content being covered.